The `/resume` picker in Claude Code has defaulted to sessions from the current directory since version 2.1.108, and pressing `Ctrl+A` shows all projects. That release improved error messages in three ways as well. Server rate limits are distinguished from plan usage limits, 5xx/529 errors show a link to status.claude.com, and an unknown slash command prompts a suggestion of the closest match.